**Prices, indicators and fundamentals in Twelve Data: a comparison**

The Twelve Data connector for Claude serves three kinds of financial data that answer different questions. Prices record how an instrument trades. Technical indicators are calculations used to analyze that trading. Fundamentals describe the company itself.

| | Prices | Technical indicators | Company fundamentals |
|---|---|---|---|
| What the connector does | Gets real-time and historical OHLCV (open, high, low, close, volume) prices | Calculates indicators | Gives access to company data |
| Stated scale | 50+ global exchanges | 100+ indicators | Seven named categories |
| Contents | Stocks, forex pairs, cryptocurrencies, ETFs, commodities, bonds | RSI, MACD, Bollinger Bands, EMA, SMA, ATR, Stochastic, Ichimoku, SuperTrend, VWAP and more | Income statements, balance sheets, cash flow, earnings history, analyst ratings, insider transactions, key executives |

The ten indicators in the table are only the named examples out of more than a hundred.

Plan choice bears on at least two of the columns. Anyone can obtain a free API key at twelvedata.com, but real-time data is among the things that paid plans unlock, which concerns prices. Premium datasets also come with paid plans, and these include extended fundamentals as well as global exchange coverage. Higher rate limits are the other benefit of a paid plan.